Programmatic tool calling is a pattern that Anthropic recommends for making Model Context Protocol (MCP) clients more context-efficient. An MCP client is the AI agent that connects to servers exposing tools and data. Under this pattern, tool results are processed in a code-execution sandbox and are not returned raw to the model. The agent writes code that can loop, filter and aggregate across calls, and only the final output of that code reaches the model's context.